**Atlar connector: query tools for transfers, schedules, approvals and rules**

The Atlar connector for Claude lets Claude query live data in the Atlar treasury platform. Six of the `query_` tools in its Claude marketplace listing are named for credit transfers, payment schedules, approval chains and rules:

```
query_credit_transfer_batches
query_credit_transfer_templates
query_payment_schedules
query_approval_chains
query_categorization_rules
query_sweeping_rules
```

Two of the six concern credit transfers, one for batches and one for templates. Another two concern rules, one for categorization and one for sweeping.